**Q: My personal Claude account was closed and I was emailed a link to my data, but it won't open. I'll just run another export, right?**

That won't work here. Repeating the export is the usual fix for an expired link, but it isn't available when the link was sent because your personal Claude account closed.

Get in touch with Support soon, whether the link has expired or simply refuses to open. Timing matters: after the account's data has been deleted, there is no way to send you the export again. Be aware too that you might not be able to make the request yourself, as an owner of your organization may have to contact Support on your behalf.